**How a goal number becomes tiers and prospect counts**

Three or four qualified prospects per gift, about a third of the total from the top one or two donations, and a taper through five or six tiers: these are the assumptions that let Claude turn a bare fundraising goal into a full gift pyramid in the Claude app. The 3-to-1 or 4-to-1 ratio applies at each level, and it is a sector rule of thumb that a given organization may beat or miss. Together, these assumptions are known as standard campaign math.